**403 from the Claude API. Full list of causes?**

There are three:

1. The organization or workspace that the credential belongs to is not allowed to perform the operation.
2. An access requirement, such as a region restriction or identity verification, blocked a request for a model that your organization can otherwise use. The error message says what to do.
3. Rarely, the model server denies a request that had already passed the API's access check.

The error type is `permission_error`, and it is not retryable. Two similar-looking problems fall outside this list: a model that your organization cannot use is normally a 404, and a beta header that your organization is not enabled for is a 400.